**How should I lay out the reference files in an Agent Skill so Claude finds the right one?**

Claude navigates a Skill's directory like a filesystem, so organize it for discovery. Three habits cover it:

- **Paths:** use forward slashes, such as `reference/guide.md`, even on Windows. Backslash paths cause errors on Unix systems.
- **Names:** let each name indicate the content. `form_validation_rules.md` says what is inside, and `doc2.md` doesn't.
- **Directories:** structure them by domain or feature. `reference/finance.md` and `reference/sales.md` are good, while `docs/file1.md` and `docs/file2.md` are the pattern to avoid.

Once the layout is in place, test it with real requests to verify that Claude can move through the structure.